Who tells the agent that its report still misses some of your criteria? In a Claude Managed Agents (beta) session with an outcome (a goal tied to a rubric), the answer is a second component that does not share the agent's context window. After every iteration, this component compares the work with the rubric and reports the shortfalls per criterion. Those per-criterion gaps go back to the agent. The component, with its own independent context window, is called the grader.